**MCP Apps (`io.modelcontextprotocol/ui`)**

MCP Apps is an official extension of the Model Context Protocol (MCP) that provides interactive HTML interfaces rendered inline in the conversation. Its identifier is `io.modelcontextprotocol/ui`. Like every MCP extension, MCP Apps is opt-in: a client uses it only if the client and the server both declare support in the `extensions` field of their capabilities. Developers implementing it in a client can review its specification in the `modelcontextprotocol/ext-apps` repository.